**Keeping students' code runs apart**

An online coding school uses an agent to run and grade submissions. One student's runaway loop hogged the grading machine, and the developer has been wiping a shared folder between jobs with a hand-written script.

The sandbox-per-session pattern for Claude Managed Agents self-hosted workers (beta) addresses both problems. Here a poller, the process that claims work from the queue, launches a fresh sandbox for each session it claims. This differs from the in-process pattern, where the claiming worker runs tool calls itself in one shared working directory.

Choose sandbox per session when you want stronger isolation: a fresh filesystem, resource limits, or per-session network controls. For the school, a fresh filesystem replaces the cleanup script, and resource limits address the runaway loop.

The `ant` CLI and the Python, TypeScript, and Go SDK workers all support this pattern. If the school runs Kubernetes, a Helm chart is available.